**Comparison: the Code Modernization plugin and the code migration kit**

Two public projects under the `anthropics` GitHub organization address moving code with Claude Code. They are separate, and a team can use either or both.

| | Code Modernization plugin | code-migration-kit-with-claude-code |
| --- | --- | --- |
| Where it lives | `code-modernization` in the `claude-plugins-official` marketplace | The repository anthropics/code-migration-kit-with-claude-code |
| What it is | A guided, command-driven workflow | A kit of prompts, templates and scripts |
| What it covers | Discovery through plan, build and proof | Large-scale language migrations |

The plugin being guided does not make it fixed. Its commands, agents and workflows are markdown and JavaScript released under Apache 2.0, and users can fork them to change the prompts or steps for their own stack.

Eight agents belong to the plugin: `legacy-analyst`, `business-rules-extractor`, `architecture-critic`, `security-auditor`, `test-engineer`, `version-delta-analyst`, `uplift-migrator` and `scaffolder`. The plugin's commands invoke them, and they can also be invoked directly. Two have a stated write limit: `uplift-migrator` and `scaffolder` write only inside the directory of their own unit.

How the plugin's large steps execute depends on the Claude Code build. Where the Workflow tool is present, five steps run as scripted multi-agent jobs with adversarial verification of findings: `extract-rules`, `harden`, `assess --portfolio`, `reimagine` and `uplift`. Older builds switch to plain subagents automatically.